The highest available seat type goes by default to any provisioned Claude user who is left out of every seat type group in the Identity Provider (IdP). On single-seat Enterprise the question doesn't arise, since each provisioned user is assigned an Enterprise seat automatically as long as the organization has one available. On the other plans, an admin who wants groups to determine seat types can optionally map them in the section named Assign seat tiers to IdP groups.